`HTTPS_PROXY` and `NO_PROXY` are ignored by Claude Code's self-hosted Agent Proxy for several kinds of traffic, where it connects directly. It does so when forwarding traffic, including Anthropic API calls from runners and sessions, and when making OAuth 2.0 token requests. Token requests with a Google Cloud service account key from a secret reference connect directly too. In a network with a corporate egress proxy, give the Agent Proxy's machine a direct route to the Anthropic API and to the hosts that your sessions call.